**Our comms team already pays for Meltwater. If we connect it to Claude, what could we actually do, and would we have to write the queries ourselves?**

According to its Claude marketplace listing, the Meltwater MCP server supports four kinds of work, all through natural language. You can search billions of news articles and social posts. You can retrieve live metrics, trends and sentiment. The server can generate Boolean queries, so a search can be described in ordinary words. It also lets you manage saved searches. The listing adds that an active Meltwater subscription is required, so your team's subscription needs to be current.